A minimum viable hookify rule, as shown by the hookify plugin's writing-hookify-rules skill in anthropics/claude-plugins-official, is a markdown file with four frontmatter fields followed by the warning message:

```markdown
---
name: my-rule
enabled: true
event: bash
pattern: dangerous_command
---

Warning message here
```

For a rule with conditions, the single `pattern` line gives way to a `conditions` list, and every item in that list carries its own `field`, `operator` and `pattern`.